**Q: I'm putting together a dashboard of how our organization uses chat projects. Am I right that the Claude API can break down a day's activity by project?**

Yes, you have that right. The Claude API has an endpoint called Get Chat Project Usage, documented under the beta organization analytics API, and it returns per-project activity for a given day. You call it with a GET request:

```
GET /v1/organizations/analytics/apps/chat/projects
```

Results use cursor-based pagination, so a day's project activity is read page by page, with a cursor marking your place in the results. A dashboard that wants the full picture for a day should follow that cursor through the remaining pages instead of assuming that the first response covers every project.